**Q: Audit's done. Can Microsoft Ads Optimizer turn it into a to-do list?**

It can, through the microsoft-ads-action-plan skill. In Microsoft Ads Optimizer, a plugin by Automations.app in the Claude marketplace, this skill takes a Microsoft Ads audit and turns it into a prioritized roadmap for optimizing Bing pay-per-click (PPC) advertising. The roadmap carries four kinds of detail, per the listing: evidence, owners, proposed tests and check dates. Like the plugin's other agent skills, microsoft-ads-action-plan is read-only.